**Questions and answers about `cmek_preserve` events**

These questions come up for organizations that have Access Transparency enabled. Access Transparency is the Claude Platform feature, available to eligible customers, that reports Anthropic personnel's access to customer content on the Compliance API Activity Feed.

*Does Anthropic ever keep content longer than the standard retention window?*
Yes, rarely. One example is a safety review that confirms severely harmful content which an ongoing investigation still needs. Keeping that content is called preservation, and each preservation adds an activity of type `cmek_preserve` to the feed.

*Does a `cmek_preserve` event prove that a person acted?*
No. A human review normally comes first, but an automated safety pipeline can also start a preservation, and the event appears either way. It reports that the retention state of the content changed, whoever or whatever changed it. Human views are reported under a different type, `anthropic_access`.

*How can we tell why something was preserved?*
Read `reason_code`. Two codes describe preservation. `policy_violation_investigation` means the content was kept during a Trust and Safety policy-violation investigation. `csae_report` means it was kept as evidence for a child safety (CSAE) report.

*We use a customer-managed encryption key (CMEK). Is preserved content still under it?*
It is not. Anthropic re-encrypts the preserved item outside the customer-managed key so that the investigation does not depend on that key. The `cmek_preserve` event is the customer's record that this key movement took place.

*Does one preservation move the rest of our data off the key too?*
No. Only the preserved content leaves. Everything else that Anthropic retains for the organization stays encrypted under the customer's key.